**Reading a folder from a coworker**

A QA analyst, Farid, receives a directory from a developer who says only, "this helps with reviews." Farid wants to know what each file will do before he loads it into Claude Code.

```
my-plugin/
  .claude-plugin/plugin.json
  skills/review/SKILL.md
  agents/reviewer.md
  hooks/hooks.json
  .mcp.json
```

This is a Claude Code plugin, a set of components loaded as one unit. The manifest, `.claude-plugin/plugin.json`, sets the name, `my-plugin`. The skill at `skills/review/SKILL.md` holds instructions that he can run as `/my-plugin:review`. In `agents/reviewer.md` is a subagent that Claude can hand work to. The file `hooks/hooks.json` contains hooks, which run on lifecycle events. Finally, `.mcp.json` adds an MCP server, which supplies Claude with tools. Anything the plugin runs will run as Farid, so reading it first is worthwhile.